**MCP connector**

The MCP connector connects to remote MCP servers from the Claude API's Messages API, with no separate MCP client required. MCP stands for Model Context Protocol. The connector is grouped with the server tools, the category that runs on Anthropic's infrastructure without handler code in your application. The servers that it is described as reaching are remote ones.